**Q: I'm about to look over a Claude Code plugin someone else wrote. Can I get a list of what it runs and what names its mod registers?**

`claude plugin validate` gained two things for this in Claude Code 2.1.333 (November 30, 2026).

First, it added a `Runs` list, which shows the commands and servers that a plugin's or a marketplace's own files name. Second, the JSON output began including the names that a mod (plugin code that uses Claude Code's `$` calls) registers:

```
claude plugin validate --json
```

That output also puts a mark on calls that may register other names. When you see the mark, the listed names may not be everything the mod registers.